The code verifier is a random secret that your back end creates on each sign-in click in Sign in with Claude (beta), and it is not part of a pushed authorization request. The JSON body sent to `https://auth.claude.com/v1/oauth/par` contains `code_challenge`, which is derived from the verifier, together with `"code_challenge_method": "S256"`. Store the verifier in the user's session. It goes to `auth.claude.com` later, in Step 3, when your back end exchanges the authorization code for the ID token.